**Website visits that start from a person's question to Claude**

Some of Anthropic's requests to websites happen because an individual asked Claude a question and Claude accessed a site in response. Site owners can decide whether their sites are reachable through such user-initiated requests. Turning this access off has a possible cost: Anthropic's system can no longer retrieve the site's content for a user query, so visibility in user-directed web search may drop. The agent behind these visits, and the one to allow or disable, is Claude-User.